**What does `extra_body` do, and is it a legit home for `temperature`?**

Saw it in an `anthropic` 1.x Python codebase and wondered if it's a hack.

**Answer:** `extra_body` is a dict that the SDK merges into the request JSON as-is. Since 1.x removed `temperature`, `top_p` and `top_k` from the method signatures, it is the way to keep sending one:

```python
# 0.x
client.messages.create(..., model="claude-sonnet-4-6", temperature=0.2)

# 1.x
client.messages.create(..., model="claude-sonnet-4-6", extra_body={"temperature": 0.2})
```

Use it only when three conditions hold together. The code sends API version `2023-06-01`, the pinned model accepts the setting (Claude Sonnet 4.6 does), and the code visibly depends on the value. If any condition fails, delete the parameter. `extra_body` cannot override the API: version `2026-10-21` rejects all three on every model.